Capability range and the cost of each output token in Claude Code come from a single choice: which frozen, already-trained weights process the request. The number of tokens produced is a separate matter, since one prompt can yield very different counts depending on how much work Claude chooses to put in. The control that fixes the weights and the per-token cost, while leaving token count undecided, is the model setting, as described in Lydia Hallie's "Choosing a Claude model and effort level in Claude Code" (July 7, 2026).